**Why a build command may stop**

If the build commands of Claude Code's code-modernization plugin halt, one cause is a high-priority business rule that a reviewer sent to discussion; they stay stopped until that rule is settled. A different verdict, marking a rule wrong, removes the rule from use as a test oracle. Both situations show up in subsequent x-ray notes, which carry analysis context to the model on legacy file reads, and a user finds them in the live pane's **Attention** list.